**A "miss" in preserved-thinking measurement**

A miss is one of two explanations when a fix for preserved-thinking breaks (Claude API, models such as Claude Fable 5.1) changes nothing in the pair diff, the `prefix_diff.py` comparison of the requests at a conversation's first break. In a miss, the slice of test conversations never ran the code path that was changed. The remedy is to extend the slice so that it does, without widening the claim about what the fix achieved. The other explanation is that the diagnosis was wrong.